Glossary is the title of the Claude Platform page at https://platform.claude.com/docs/en/about-claude/glossary. It collects key terms and concepts, and its scope has two parts: working with Claude and working with language models. The glossary is listed as a learning resource, next to Quickstarts, Courses, the Claude Cookbook and the use case guides, and it is the one among them that deals with vocabulary.